A storage destination is a bucket that you connect under **Storage destinations** on the Data retention page in the Claude Console. Once connected, it can be selected for a workspace under **Sealed Safety Data storage**, for encrypted prompts, responses, and model reasoning, or under **Safety Case and Transcript storage**, for material your team can read. These settings are used with Enterprise Frontier Safeguards (EFS), which is in beta.